Every few weeks a hotel group hires another front-desk supervisor, and Marco on the People team retypes three paragraphs to get a schedule for that person's first five days. He would like one short command.

In Claude, a skill is a saved set of instructions for one task, run by typing / and the skill's name. The example first-week-plan skill in Claude Academy's HR tutorial drafts a new hire's first-week plan from the team's template. It is something a team creates, by asking Claude to turn a working request into a skill and saving it.

Once Marco has saved his version, he replaces the hiring manager's notes in his Claude project, which holds the team's reusable files, and opens a new chat there. He types `/first-week-plan` and the new supervisor's details.